For its paid tier, a gardening app needs a year-long growing almanac written as one continuous text, longer than the 128,000-token cap on a normal batch request. In the Python SDK, the developer requests extended output, a beta feature found only on the Message Batches API (Claude's asynchronous bulk API) that allows `max_tokens` up to 300,000. The call goes through `client.beta`, passes the beta header in `betas`, and takes both types from `anthropic.types.beta`:

```python
import anthropic
from anthropic.types.beta.message_create_params import MessageCreateParamsNonStreaming
from anthropic.types.beta.messages.batch_create_params import Request

client = anthropic.Anthropic()

message_batch = client.beta.messages.batches.create(
    betas=["output-300k-2026-03-24"],
    requests=[
        Request(
            custom_id="long-form-request",
            params=MessageCreateParamsNonStreaming(
                model="claude-opus-5-5",
                max_tokens=300_000,
                messages=[
                    {
                        "role": "user",
                        "content": "Write a detailed week-by-week vegetable gardening almanac for a full year.",
                    }
                ],
            ),
        ),
    ],
)

print(message_batch)
```

This example runs on Claude Opus 5.5. Any substitute must have a batches ceiling in the output limits table; on Claude Opus 5.6 and Claude Sonnet 5.6, asking for more than 128,000 output tokens fails even with the header.